A student teacher needs easier and harder versions of a lesson on the branches of government, but the standards connection is not set up in her session. She asks whether the work has to wait.

It can go ahead. The `k12-lesson-differentiation` skill in Anthropic's k12-teacher-skills repository covers the case where the Learning Commons Knowledge Graph (KG), the connector that provides academic standards across all 50 states, is not connected for a Social Studies lesson. The skill tells Claude to proceed from best knowledge and to add this footer to the teacher plan:

*"Generated without the Learning Commons KG. Standard text, prerequisite grounding, and misconceptions reflect general best practice."*

The footer tells her that the standard's wording was not retrieved from the Knowledge Graph. This fallback applies only without the connector; when it is connected, the skill treats not calling it as a critical failure.